# Code review: a shell script that promotes a service account in a Claude API workspace

The pull request adds this call to the Claude API's Update Service Account Workspace Member endpoint:

```bash
curl https://api.anthropic.com/v1/organizations/workspaces/$SERVICE_ACCOUNT_ID/service_accounts/$WORKSPACE_ID \
    -H 'Content-Type: application/json' \
    -H "Authorization: Bearer $ANTHROPIC_API_KEY" \
    -d '{"workspace_role": "admin"}'
```

**Blocking: the IDs are swapped.** The endpoint has two string path parameters. The segment after `workspaces/` is `workspace_id`, the ID of the workspace, and the segment after `service_accounts/` is `service_account_id`, the ID of the service account. The script has them in reverse.

**Blocking: `"admin"` is not an accepted role.** The `workspace_role` parameter takes one of four values, which are `"workspace_admin"`, `"workspace_developer"`, `"workspace_restricted_developer"` and `"workspace_user"`. For this promotion the value is `"workspace_admin"`.

**Please confirm: what does the variable hold?** Passing the credential as a Bearer token is correct. The name `ANTHROPIC_API_KEY` could mislead a maintainer, though. Its content has to be an OAuth access token with the `org:admin` scope, and an Admin API key is not accepted by this endpoint.

**Non-blocking: no version header.** Leaving out `anthropic-version` is allowed, because it is an optional string header here. The suggested version below includes it with the value `2026-10-21`.

```bash
curl https://api.anthropic.com/v1/organizations/workspaces/$WORKSPACE_ID/service_accounts/$SERVICE_ACCOUNT_ID \
    -H 'Content-Type: application/json' \
    -H 'anthropic-version: 2026-10-21' \
    -H "Authorization: Bearer $ANTHROPIC_API_KEY" \
    -d '{"workspace_role": "workspace_admin"}'
```

With the IDs in order and the role name fixed, the call makes the service account a workspace admin.